`anthropic.lib.tools.mcp` provides `async_mcp_tool`, which a Python worker in a Claude Managed Agents (beta) self-hosted sandbox applies to each tool listed by a Model Context Protocol (MCP) server. With `mcp_session` as an initialized MCP session and `client` as `AsyncAnthropic(auth_token=environment_key)`:

```python
listed = await mcp_session.list_tools()
mcp_tools = [async_mcp_tool(tool, mcp_session) for tool in listed.tools]
await EnvironmentWorker(
    client,
    environment_id=environment_id,
    environment_key=environment_key,
    workdir="/workspace",
    tools=lambda env: [*beta_agent_toolset_20260401(env), *mcp_tools],
).run()
```

Read the key from `ANTHROPIC_ENVIRONMENT_KEY` and the ID from `ANTHROPIC_ENVIRONMENT_ID`. Create `/workspace`, or whichever working directory you use, before launching the worker.